**Switching models in a conversation that contains reasoning**

When a conversation moves from one Claude model to another, the new model receives `thinking` blocks that a different model wrote. Whether it can read them is its own question, distinct from whether the history was edited. With preserved-thinking models, for example Sonnet 5.5, Claude Haiku 5.5 and Claude Fable 5.2, the Claude API treats the two questions separately. Edited history is the subject of the conversation check, which matches the sent transcript to each block's `signature`. Readability by the current model is decided by the model check.